**Q: When I group cost by a `tags.claude_apps[...]` key, whose value shows up, the chat's or the Project's? I'm also seeing nulls.**

It depends on whether the usage belongs to a claude.ai Project. On the Claude API's beta endpoint `GET /v1/organizations/analytics/cost`, grouping by `tags.claude_apps[<key>]` shows the chat or session's value for usage with no `claude_project_id`. Otherwise it shows the Project's value, and that value is null if the Project has none for the key, which can explain your nulls.

One case is not guaranteed either way: a value set on a chat or session while it's in that Project may or may not count, so don't rely on it in your reports.